The Sequence connector is an entry in the Claude marketplace, listed with the description "Billing, invoicing, and revenue data tools for Sequence." Once added to Claude, it lets Claude work with a user's billing and revenue data in Sequence. According to its marketplace listing, the result is that the user can answer revenue and billing questions in plain language instead of navigating dashboards and exports.